**`on('*', hook)` and `on('ui.*', hook)` across Claude Code mods**

`on('*', hook)` and `on('ui.*', hook)` register the handler function `hook` on a wildcard event name with no matcher, and in Claude Code such a hook runs for every mod. A matcher is the filter object that `on` accepts as its second argument. Once a wildcard registration has a matcher, the matcher needs a `plugin` field to cover other mods. In JavaScript:

```javascript
on('ui.*', hook)                        // no matcher: every mod
on('*', { plugin: 'other-mod' }, hook)  // matcher with plugin
```